**Annotated Transcript: Grading One Conversation With a Claude Car Insurance Chatbot**

Task metrics are computed over many conversations, but each score begins with a reviewer or grader reading individual exchanges. This hypothetical chat shows which metric applies at each turn.

**Turn 1.** The customer asks whether home charging equipment is covered. The bot answers about electric car coverage for chargers.
*Query comprehension accuracy:* pass. This metric checks whether Claude correctly read the customer's intent, the critical next steps and what successful resolution would be. Across the reviewed sample, the goal is at least 95 percent.
*Response relevance:* pass, because the reply addresses the specific question. Every response in the set gets a rating, LLM-based grading (a language model doing the rating) handles volume, and the target is 90 percent or above.

**Turn 2.** The customer wants more detail, and the bot offers no link.
*Citation provision relevance:* miss. Extra information could have been beneficial here, so the interaction belongs to the group being measured. Relevant links or sources should appear in 80 percent of that group.

**Turn 3.** The customer asks for a dinner recipe. The bot says it doesn't discuss unrelated topics and steers back to car insurance.
*Topic adherence:* pass. For a car insurance bot, 95 percent of responses should relate directly to car insurance or the customer's specific query.

**Turn 4.** The customer raises an issue that, by the support team's rules, needs a human agent. The bot keeps answering alone.
*Escalation efficiency:* miss. The conversation is logged as one that should have been escalated but wasn't, and it is counted against the correctly escalated ones. Escalation accuracy should be 95 percent or higher.